**Questions and answers on the tools in BWG Global Research's Claude plugin**

*What is the plugin for?*
By BWG Global Research's own account in its Claude Marketplace listing, the plugin gives investors direct access to BWG's proprietary primary research, delivered through the AI tools those investors already use and have customized.

*How many tools does it include?*
There are nine tools, each a named operation that Claude can use: `bwg_cancel_event_registration`, `bwg_forward_schedule`, `bwg_forward_schedule_changes`, `bwg_my_registered_events`, `bwg_register_event`, `bwg_search_documents`, `bwg_search_shared_custom_library`, `fetch` and `fetch_shared_custom_library`.

*Which of them concern events?*
Three do. They are `bwg_register_event`, `bwg_cancel_event_registration` and `bwg_my_registered_events`.

*Which concern BWG's research schedule?*
The schedule pair is `bwg_forward_schedule` and `bwg_forward_schedule_changes`.

*Which are used for searching and retrieving?*
The remaining four make up the largest group: `bwg_search_documents` and `bwg_search_shared_custom_library` on the search side, and `fetch` and `fetch_shared_custom_library` on the retrieval side.

*Do all the tool names start with `bwg_`?*
No. The two retrieval tools, `fetch` and `fetch_shared_custom_library`, have no prefix, while the three event tools, the two schedule tools and the two search tools all carry it.

*How do the groups add up?*
Three event tools, two schedule tools and four search and retrieval tools give the total of nine that the BWG Global Research plugin provides.